**I sent three messages quickly with the TypeScript Agent SDK, each with its own `uuid`, and the result named only the third. Did the first two get lost?**

Not necessarily. When you send several messages close together, Claude Code can merge them into one turn. The `user_message_uuid` field, which echoes the ID of the message being answered, then holds only the last message's `uuid`. To match the reply to any of the merged messages, search `user_message_uuids` (plural, Agent SDK v0.3.259 or later), the list of every message of yours that the turn answered:

```typescript
const answered = result.user_message_uuids?.includes(myUuid);
```

Here `myUuid` is the `uuid` you set on the message. As for the single field, a turn started by a regular message, meaning one without `isSynthetic: true`, answers that message for its whole run.